A checkbox about protected health information, selected while turning on Enterprise Frontier Safeguards (EFS, beta) in the Claude Console, clears one Claude Admin API failure. It applies to organizations with a Business Associate Agreement (BAA) that try to attach their own Amazon S3 bucket to a workspace, or to create a workspace with that bucket attached. A failed create leaves no workspace behind, and a failed attach changes nothing unless its `message` lists saved changes. The error code is `baa_confirmation_required`.